**Q: First-year teacher here, with a first-grade class. What does the `k12-lesson-differentiation` skill say about my below-level readers?**

First grade falls in the K–2 band of rule R3.5, the foundational literacy check in the ELA reference of Anthropic's `k12-lesson-differentiation` skill. For K–2, the reference notes that phonics or decoding gaps are possible, especially if the student is receiving Tier 2 support. Comprehension scaffolds, meaning supports that help a student understand a text, still have a place. The reference calls them appropriate as concurrent supports and tells Claude to treat them that way. They are not to be treated as root-cause interventions for a student whose barrier is phonics or decoding.